Zero data retention (ZDR), including the ZDR that covers Claude Code through API keys or Claude Enterprise, is enabled one organization at a time. Creating another organization under the same account does not carry ZDR over to it. Your Anthropic account team has to enable ZDR separately for every new organization.